**Skipping tunnel creation in the Console**

A team that wants its host to create the MCP tunnel has no Console creation step in which to enable **Set up programmatic access**. It therefore builds its federation rule on the Workload identity page of the Claude Console (`platform.claude.com/keys/workload-identity`) and supplies no tunnel ID. A team that prefers an existing tunnel creates it in the Console with that option switched on and passes the resulting `tnl_...` value to the setup component. The environment variable carrying this choice is `TUNNEL_ID`. MCP tunnels on Claude Platform are in research preview.